**Which kinds of endpoints can't use a vault credential?**

*Auditing our integrations before moving secrets into Claude Managed Agents vaults. Anything that rules a service out? One of them is Slack notifications.*

Look at where each service expects the secret. An environment-variable credential appears in the sandbox as a placeholder, and the vault swaps in the real value in request headers and body only. A secret embedded in the URL path is never substituted, so any endpoint that authenticates that way can't be vaulted.

Slack incoming-webhook URLs fall into that group, because the secret is part of the path. Switch such integrations to header-based auth. For Slack, that means calling `chat.postMessage` with a bot token in the `Authorization` header, a location that substitution does cover.